`build-zoom-virtual-agent`, the Zoom Virtual Agent reference skill in the partner-built Zoom plugin for Claude (anthropics/knowledge-work-plugins), chains to four other skills of the same plugin. The contact-center skill covers Contact Center app/web/mobile patterns. The oauth skill covers OAuth app setup and tokens. The rest-api skill covers API workflows for knowledge-base automation, and the webhooks skill covers event-driven backend follow-up. The links use these relative paths:

```
../contact-center/SKILL.md
../oauth/SKILL.md
../rest-api/SKILL.md
../webhooks/SKILL.md
```